**What is sent when rating a Claude Code session**

Only the rating is recorded when a user responds to the question "How is Claude doing this session?" in Claude Code. Choosing "Dismiss" counts as a response and is handled the same way. Anthropic gathers no transcript, input, output, or other session data as part of that rating step. The prompt is meant to measure product satisfaction, which sets it apart from `/feedback` reports and thumbs up/down feedback. It is called the session quality survey.